**Keeping a BigQuery query outside the concurrent-query limit**

A BigQuery query can avoid the concurrency limit by being submitted as `BATCH`, with the trade-off that it is queued and may wait. A job that does not choose gets `INTERACTIVE`, which does count against the concurrent-query limit. The bigquery-api skill in claude-tag-plugins documents this choice as part of the query job configuration sent to `jobs.insert`, under the field name `priority`.

```json
"priority": "BATCH"
```